A customer success lead wants an onboarding walkthrough for new clients, but the pricing figures change often, and he wants the piece to show his company's own charts and screenshots with no synthetic presenter. Claude Motion, Anthropic's beta animation tool on Team and Enterprise plans, fits both wishes because of how it is built. Claude writes code that animates his text, charts, shapes, and images, so any word, number, or timing can be changed later, for instance when a price moves. Claude Motion does not use a video generation model. As a result the output contains no generated footage and no AI-generated people. Anthropic describes the product as built for explaining the user's own work, which is what his walkthrough does.